**Q: How do I recover automatically when a Zoom access token expires mid-job?**

Zoom error code `201` with HTTP 401 means the access token has expired. The partner-built Zoom plugin in Anthropic's `knowledge-work-plugins` repository offers a sample, `apiCallWithRetry`, that detects this pair, calls `refreshAccessToken()`, puts the new token in the `Authorization` header after `Bearer`, and retries the request once:

```javascript
async function apiCallWithRetry(url, options) {
  try {
    const response = await fetch(url, options);
    
    if (response.status === 401) {
      const error = await response.json();
      
      if (error.code === 201) {
        // Token expired - refresh and retry
        const newToken = await refreshAccessToken();
        options.headers['Authorization'] = `Bearer ${newToken}`;
        return await fetch(url, options);
      }
    }
    
    return response;
  } catch (error) {
    console.error('API call failed:', error);
    throw error;
  }
}
```

A 401 with any other code is returned without a retry.